"Server busy reading large transcripts" is a Compliance API 429 that a single endpoint returns:

```text
GET /v1/compliance/apps/sessions/local/{session_id}/messages
```

It might occur for a page of a very large local session (one run on a user's machine), with either `order` value. The error is not a rate limit and not a limit on your organization, and it does not indicate that the shared limit or any other request budget was exceeded.